The always-allow archive pattern in Inference hooks changes the direction in which transcript data travels. Anthropic pushes each governed request's transcript to your AI security server as an HTTPS `POST`; the server answers `{"action": "allow"}` every time and keeps a copy. Nothing on your side has to ask for new data on a schedule, which makes the pattern a push-based substitute for polling the Compliance API. It is an option only for Claude Enterprise organizations, since Inference hooks are limited to them.